**Q: `errors` is 0 in my MCP Inspector load-test summary, but `errorRate` isn't. Bug?**

No. Check `toolErrors`. The summary keeps two kinds of failure apart. `toolErrors` counts results that carry `isError: true`, which means the tool ran and reported a failure itself. `errors` counts calls that never produced a result at all, for example a protocol error, a request timeout or a dropped connection.

`errorRate` adds both counts, divides by `requests` and rounds to four places. A run with only tool-reported failures therefore shows `errors: 0` and a non-zero rate. The reverse case works the same way: 23 `errors` and 0 `toolErrors` over 41210 `requests` gives an `errorRate` of 0.0006.